Replies from the test run were cut off after a few words, so the developer of a grant-writing assistant on Claude Fable 5.2 concluded two things: the run was faulty, and it must have been nearly free. Both conclusions are mistaken.

The run used `drop_block_probe.py` to measure preserved thinking, the Claude API check that a replayed `thinking` block still matches the `system` prompt, `tools` and messages it was created under. The verdict is decided before the first output token, so a long answer adds nothing. The probe caps `max_tokens` at 16 by default for that reason.

The input is still billed, and a `/v1/messages` replay spends real money. The estimate is the number of requests times their input size at current rates, which should be looked up, not remembered. Approval for the whole measurement budget comes once, before the first run.